**Hidden repository files in a plugin zip**

Kenji zips his working copy of a plugin on a Mac for a port authority's administrator. The folder contains `.github/`, `.gitattributes`, `.gitignore`, `.DS_Store` and a file called `résumé.md`, and he isn't sure which ones matter.

Claude for Government has naming rules for plugin packages uploaded on the **Plugins** card. File and folder names must be ASCII, so `résumé.md` needs a name such as `resume.md`. Nothing in the package may start with a dot apart from `.claude-plugin/`, which holds the manifest, and a root `.mcp.json`. Repository files such as `.github/` or `.gitattributes` must be left out, so Kenji deletes both before zipping. He can ignore `.gitignore`, `.DS_Store` and Apple's `__MACOSX/` folders, because the upload drops those automatically.